# Briefing: the agent-development skill in plugin-dev

**What it is.** The agent-development skill is one of seven in Anthropic's plugin-dev toolkit for building Claude Code plugins. It serves developers who are creating autonomous agents, defining how an agent behaves, or implementing AI-assisted agent generation.

**The file it teaches.** A plugin agent is defined in a file made of YAML frontmatter and a system prompt. Five frontmatter fields are covered: `name`, `description`, `model`, `color` and `tools`. For reliable triggering, the description is written with `<example>` blocks.

**Design guidance.** System prompt design is presented through four patterns: analysis, generation, validation and orchestration. The skill also explains validation rules and how to generate an agent with AI assistance using Claude Code's own prompt, which the toolkit's README calls "Claude Code's proven prompt".

**What ships with it.** There are 2 examples: agent-creation-prompt shows the AI-assisted workflow, and complete-agent-examples contains 4 full agents. The 3 reference docs are agent-creation-system-prompt (from Claude Code), system-prompt-design and triggering-examples. A single utility script, `validate-agent.sh`, completes the set.

**How it loads.** Trigger phrases include "create an agent", "add an agent", "write a subagent", "agent frontmatter" and "autonomous agent". The neighboring command-development skill, which deals with slash commands, has its own wording: "create a slash command", "add a command", "command frontmatter", "define command arguments" and "organize commands".